# Why an old checkpoint stays useful

Anthropic maintains one transparency log for each organization that has Access Transparency enabled. The log is in beta and is read through the Compliance API. It is append-only, and its signed checkpoints commit to every entry so far through a Merkle tree hash. A checkpoint you kept is therefore your own record of what the log said on that day.

Anthropic's open-source verifier, `axt-verify`, can make that record and test against it. `--save FILE` writes the verified checkpoint verbatim. Archive the file in storage you control, for example daily. A later run given `--from FILE` requires the log to prove that it still extends the archived checkpoint, and verification fails if it cannot.

Two events might seem to break this chain. Neither does.

**A planned signing key rotation.** Anthropic announces the rotation in the published key fingerprints at least 30 days ahead, with the switch date, what changes on it, and when to upgrade `axt-verify`. The append-only proof from a saved checkpoint does not depend on which key signed it. Archived checkpoints keep verifying because earlier keys stay in the verifier key set. One flag does change: an archive signed by a key that has since rotated out goes to `--from-trusted` instead of `--from`. After the switch, verify one checkpoint signed by the new key and a consistency proof leading to it from your saved checkpoint. Together they cover every earlier entry, since a checkpoint commits to the whole history.

**A period without Access Transparency.** If the organization stops using the feature, nothing is deleted, and the same endpoints keep serving the log. Verification should continue as before. Enabling the feature again continues the same log, and consistency proofs span the gap.